**Streaming input in the Claude Agent SDK**

Streaming input is an input mode of the Claude Agent SDK in which the session stays open while the agent runs. Because the session doesn't close after the first answer, the application can send it a second message, a third, and more. The same mode lets an application attach images to a message. It also lets the application stop one of Claude's responses partway through and point Claude in a different direction.